**The signed statement is valid, yet no token comes back**

A coffee roaster's wholesale quoting agent runs on a self-hosted Claude Managed Agents server with the `oauth_exchange` supplier, which trades a signed assertion from your callback for a short-lived gateway token. The company's OAuth token endpoint refuses each request because it expects a scope.

Unless told otherwise, the server sends that endpoint two things only: `grant_type` and the assertion. When the endpoint needs more, add `client_id`, `scope`, `params`, or `auth` under `inference.credentials.exchange`. The Configuration reference gives their values. Here, adding `scope` is the step to take.

Some endpoints need something that those four fields can't express. In that case, remove `exchange` altogether. The callback then gets the access token itself and returns it in the `assertion` field, and the server sends that value to the gateway:

```json
{ "assertion": "<access token>", "reuse": "session" }
```